Test requests come late in the setup for offering Enterprise Frontier Safeguards (EFS) to customers on Claude Platform. They should be sent only after Anthropic has approved the company's first user profile. Two routes lead to that approval: the company can onboard its first customer, or it can use one user profile for its whole application.